**Why the iOS Simulator pane may stay closed**

The iOS Simulator pane in Claude Code Desktop is meant to open automatically when Claude builds, installs, launches or checks an app in a simulator. The feature is in public beta on macOS. If it doesn't appear when Claude runs the app, there are two broad explanations to consider. Claude may not have recognized that you wanted the app run or tested, or the simulator tooling may be missing, since the desktop app doesn't include Apple's simulator tooling.